**Decision Guide: Is It Time to Build a Go-to-Market Function?**

Building a go-to-market (GTM) function is one of four challenges that Anthropic's "The Founder's Playbook: Building an AI-Native Startup" assigns to the Scale stage. The others are delegating the operational layer, scaling technical operations and scaling organizational functions. The checks below apply the guide's reasoning about GTM.

**Where has growth come from so far?** During the Idea, MVP and Launch stages it often originates in founder-led selling, whether a well-timed Product Hunt post or personal relationships with early customers. The guide says this organic growth works only up to a point, and that most startups reach the limit in the Scale phase.

**Do you see signs of the ceiling?** The guide lists these:
- User curves are flattening.
- Customer acquisition costs are rising.
- The pipeline moves only when the founder is personally involved.

**If the signs are present, what has to be built?** Growth at Scale requires a dedicated engine for reaching new and broader audiences. A legitimate GTM motion, according to the guide, involves new systems and processes and also a brand voice and a story about the product. The voice and story matter because the company now has to reach whole audiences, such as investors and enterprise buyers, in addition to individual new users.

**Is inexperience or small size an obstacle?** The guide acknowledges that most startup founders have probably never run marketing, sales or analyst relations programs. It also says a GTM function does not have to be large to be effective, and that the AI infrastructure used to build the product can bootstrap the work of bringing it to market.